During a review, a security engineer named Amara found a developer whose Claude Code ran any shell command without isolation, although no single policy granted that combination.

The Claude apps gateway was using `policy_mode: layered` (Claude Code v2.1.316 or later on every replica), where matching policies can add up to looser rules than any one gives alone. The `match: {}` catch-all set `sandbox.enabled: true`, one group's policy set `permissions.allow: ["Bash"]`, and another's set `sandbox.enabled: false`. A member of both groups received `Bash` allowed with the sandbox off.

The fix is to list the policy that allows `Bash` first and copy the catch-all's whole `sandbox` block into it:

```yaml
managed:
  policy_mode: layered
  policies:
    - match: { groups: [shell-users] }
      cli:
        permissions: { allow: ["Bash"] }
        sandbox: { enabled: true }
    - match: { groups: [no-sandbox] }
      cli:
        sandbox: { enabled: false }
    - match: {}
      cli:
        sandbox: { enabled: true }
```